Mei is a data analyst writing a Model Context Protocol (MCP) server that queries her team's reporting database. It communicates with its client over the STDIO transport, and it needs a database key. After reading about OAuth sign-in flows for MCP, she began sketching access tokens and an authorization server for her little tool.

That work does not apply to her case. The flow in the MCP authorization specification (version 2026-07-28) is defined for HTTP-based transports. Implementations that use STDIO SHOULD NOT follow it, and should retrieve their credentials from the environment instead.

For Mei, this means placing the database key in the environment in which the server runs and having the server read it from there. If she later rebuilds the server on an HTTP-based transport and supports authorization, it SHOULD then conform to the specification.